**My scheduled deployment started a little after the time Terraform listed for it. Is something wrong with the scheduler?**

A short delay is documented behavior. The documentation for the Anthropic Terraform provider's `anthropic_beta_deployments` data source says that each fire of a deployment's cron schedule is offset by a small per-schedule jitter. As a result, a run actually starts at or shortly after the time listed in `upcoming_runs_at`, the attribute under `items.schedule.cron` that holds up to 5 upcoming cron occurrences. For the real start time, `last_run_at` records when the most recent scheduled run actually started.